Priya, a developer at a freight brokerage, has already settled on her project: dispatchers should get shipment messages inside the company's Zoom chat. She now wants reference material that Claude can draw on while they build it.

The partner-built Zoom plugin in Anthropic's knowledge-work-plugins GitHub repository includes a skill for this stage, `build-zoom-team-chat-app`, invoked as `/build-zoom-team-chat-app`. It is a background reference for Zoom Team Chat and is meant for use after the workflow is clear, especially when the difference between the Team Chat API and the Chatbot API matters. It covers user-scoped messaging integrations, chatbot experiences, rich cards, buttons, slash commands and chat webhooks.

Someone who has only an app idea can begin with the plugin's `/start` workflow, which routes to the right product and build path. Priya is past that point, so she uses `/build-zoom-team-chat-app`.